**My agent's conversation gets long, and I'd like to pick the moment it gets summarized. Is there something for that in the Go SDK's tool runner?**

Yes, the `compact-2026-09-04` beta leaves the timing of compaction to you. A request carrying the `Compaction` param returns a single `compaction` block, and that block takes the place of the messages it summarizes. In the Anthropic Go SDK's tool runner, you call `CompactBeforeNextTurn()` and the runner handles the request and the replacement. The runner won't add the beta on its own, so list it in `Betas`:

```go
runner := client.Beta.Messages.NewToolRunner(tools, anthropic.BetaToolRunnerParams{
	BetaMessageNewParams: anthropic.BetaMessageNewParams{
		Model:     anthropic.ModelClaudeSonnet5_6,
		MaxTokens: 1024,
		Betas:     []anthropic.AnthropicBeta{anthropic.AnthropicBetaCompact2026_09_04},
		Messages: []anthropic.BetaMessageParam{
			anthropic.NewBetaUserMessage(anthropic.NewBetaTextBlock("Find every page that mentions rate limits.")),
		},
	},
})

// Later, when you want the history summarized:
runner.CompactBeforeNextTurn(anthropic.BetaCompactionConfigUnionParam{})
```